**Q: With Claude Docs connected in Claude Code, will my README end up on claude.ai? And what if I just want a Word file for a spec?**

The README won't move. Claude Code keeps a document that belongs in the codebase as a file, even while the `claude.ai Claude Docs` connector is connected. Claude Docs is where documents meant for other people go, such as a spec or a proposal.

For a document that would normally go to Claude Docs, state the file format you want and Claude produces a file instead. `.docx` works, and so does asking for a Markdown file in the repository:

```text
Write the spec as a .docx file.
```